Coming from firewall work, Hassan prepared a spreadsheet of IP addresses and port numbers for the servers that Claude's tools should reach at his emergency management office. That format does not fit **Allowed network hosts**, the Claude for Government setting on the **Config** page that lists where tools in Claude Desktop and Claude Code may connect.

Entries are hostnames or wildcard patterns, not IP addresses or ports:

```
example.com
*.example.com
```

They match by name, not by the address a name resolves to, so Hassan rewrites his list with the names the servers go by. He also watches the count. The list holds up to 200 entries, and each hostname that **Add package registries** adds counts toward that total.